# Why the Claude Office add-in sometimes needs a customer-owned Entra app

The claude-for-msft-365-install plugin, published in the GitHub repository anthropics/financial-services, is admin tooling that configures the Claude Office add-in to call an organization's own cloud instead of Anthropic's API. Anthropic has a default multi-tenant app in Microsoft Entra (Azure AD), but several manifest configurations require an app registration in the customer's own tenant. Two reasons account for this. Either the token's `aud` (audience) claim must match a resource that the customer controls, or the tenant is in a sovereign cloud where Anthropic's app does not exist.

Setting any one of four manifest keys creates the requirement. With `graph_client_id`, used for Outlook, Microsoft Graph permissions are consented against the customer's app rather than Anthropic's. With `entra_scope`, the access token must be audienced to the customer's API resource. With `gateway_auth_source=entra`, the customer's gateway or a Foundry resource validates a token audienced to that resource. Finally, any `graph_cloud` value other than `global` calls for a customer app, because Anthropic's app exists only in the commercial cloud.

Registration starts in the Entra admin center under App registrations → New registration, and the app is single-tenant. In the simplest topology one app plays two parts. It is the client, which the add-in signs in as, and it is the resource, for which the backend validates tokens. An organization whose policy requires it can split these parts into two apps.

Sovereign tenants follow the same steps in a different portal, since apps don't replicate across Microsoft national clouds. US Gov tenants (GCC High and DoD) register at `portal.azure.us` and 21Vianet tenants at `portal.azure.cn`, and the manifest gains `graph_cloud=us-gov-high`, `us-gov-dod` or `china`.